The serial position effect is a memory pattern that psychologists have studied for over a century. Items at the beginning of a list benefit from primacy, meaning that they get rehearsed more, and items at the end benefit from recency, meaning that they are still fresh. The middle of the list gets neither advantage, so recall forms a U-shaped curve. Large language models exhibit the same pattern across their context, which makes the effect relevant to anyone arranging a long prompt for Claude.